A meditation-journal app worked until a developer raised the request-wide reuse period to an hour. Now every call fails with a 400 error. A middleware layer, it turns out, still stamps the last block of each request with `"cache_control": { "type": "ephemeral" }`, which has the default 5-minute lifetime.

The conflict is between two parts of Claude's prompt caching on the Messages API. Automatic caching, the top-level `cache_control` field, targets the last block. When that block already has an explicit `cache_control` with the same TTL (cache lifetime), automatic caching is a no-op, which is why the overlap went unnoticed. When the TTLs differ, the API returns a 400 error. The new setting was:

```json
{ "cache_control": { "type": "ephemeral", "ttl": "1h" } }
```

Removing the middleware's marker from the last block, or making both TTLs match, ends the error.